# Worked example: greeting "tunnel" through the sample server

This example follows the sample path of `/create-docker-mcp-tunnel`, the command in the mcp-tunnels plugin that stands up an Anthropic MCP tunnel (an outbound-only link from a private network to Claude) with Docker Compose and manually supplied credentials.

**The server.** `hello_server.py` imports `FastMCP` from `mcp.server.fastmcp`, creates `FastMCP("hello-server", host="0.0.0.0", port=9000)`, registers a `hello` tool using `@mcp.tool()`, and starts with `mcp.run(transport="streamable-http")`. Compose runs it like this:

```yaml
  hello-mcp:
    image: python:3.13-slim
    working_dir: /app
    volumes:
      - ./hello_server.py:/app/hello_server.py:ro
    command: sh -c "pip install --quiet mcp && python hello_server.py"
    restart: unless-stopped
```

**The route.** Anthropic's proxy, mcp-proxy, reads `routes` as a flat subdomain-to-URL map rather than a list. One entry is enough here, though the map can hold more:

```yaml
routes:
  echo: http://hello-mcp:9000
```

**The agent.** The tunnel agent cloudflared runs `tunnel --no-autoupdate run --url http://localhost:8080`. The manual flow pushes no ingress rules server-side, so dropping `--url` makes cloudflared answer every request with a 503.

**The check.** From the deployment directory:

```bash
docker compose up -d
sleep 5
docker compose logs mcp-proxy | grep -i "route configured"
docker compose logs cloudflared | grep -i "Registered tunnel connection"
```

With a single route, the first grep should print one line and the second should print four. An empty first result is not yet a failure, because the containers need a few seconds. The greps should be run again.

**The call.** In the Claude Console, the user opens Managed Agents → Sessions, starts a new session, picks Create new agent in the agent picker, clicks + MCP Server and selects the tunnel. Subdomain is `echo` and Path is `mcp`, because FastMCP's `streamable-http` transport serves at `/mcp`. The test prompt is "Use the hello tool to greet tunnel.", and the expected outcome is a tool call with its result.